Reusing one browser driver across multiple agent runs is possible with the beta browser toolset in the Anthropic Python and TypeScript SDKs. The driver, which operates the browser, is left open when a run finishes, so the next run can take the same instance. Cleanup therefore belongs to your code after the last run. Both points follow from a single behavior: the SDK tool runner never closes the toolset.